On his first week covering a new name, an associate does not know what the market expects from the coming quarter, or even whether the results arrive in the morning or the evening. Those gaps are what the first step of the `earnings-preview` skill fills. The skill is in Anthropic's anthropics/financial-services repository, and its step called Gather Context gives Claude four tasks.

Claude identifies the company and the reporting quarter. It pulls consensus estimates through web search, covering revenue, EPS (earnings per share) and key segment metrics. It finds the earnings date and time, distinguishing pre-market from after-hours. Finally, it reviews the company's prior quarter earnings call for any guidance or commentary. Because consensus estimates change, the skill also says always to note their source and date, which lets the associate see how fresh the figures are.